**Two of our services hit the same memory store with different API keys. Which filters help me find what one of them deleted during a given hour?**

ListMemoryVersions in Claude Managed Agents (beta) covers all three dimensions. It lists memory versions, the snapshots recorded for each change in a memory store, and you can narrow them in these ways:

- By origin, with `api_key_id` or `session_id`.
- By kind of change, with `operation` (`created`, `modified` or `deleted`).
- By time, with `created_at_gte` for the lower bound and `created_at_lte` for the upper bound.

For your case, the relevant filters on `GET /v1/memory_stores/{memory_store_id}/memory_versions` are `api_key_id`, `operation` set to `deleted`, and the two time bounds. A `memory_id` filter also exists for a single memory. Send the `agent-memory-2026-07-22` beta header on raw requests.